**Q: In a RAG setup, the model is the thing that goes and searches the knowledge base, right?**

Not necessarily. Retrieval augmented generation (RAG) means that information from an external knowledge base is retrieved at runtime and passed into the model's context window along with the query. The technique doesn't require the model to be the one doing the retrieving.

The model can take on that job, though. With tool use and a retrieval function, a model such as Claude can retrieve the data itself. Both arrangements count as RAG: one where the data is fetched for the model and handed to it, and one where the model fetches it through a retrieval tool.